**Advisor tool output and the top-level `max_tokens`**

The advisor tool (type `advisor_20260301`, in beta on the Claude Messages API with the header `advisor-tool-2026-03-01`) lets a faster executor model consult a higher-intelligence advisor model mid-generation. The output that the advisor produces is its largest cost driver. The request's top-level `max_tokens` field does not bound that output, so lowering it will not shorten the advice. Advisor length is controlled separately, either through a prompt that addresses the advisor or through a `max_tokens` value on the tool definition.